Task isolation in SEP-1686, the Model Context Protocol Tasks proposal created 2025-10-20, means scoping task IDs to prevent unauthorized access. Receivers, the parties that run and store tasks, SHOULD bind each task to the session that created it if sessions are supported, and to the authentication context if authentication is used. They SHOULD also reject `tasks/get`, `tasks/list` or `tasks/result` requests aimed at tasks from different sessions or auth contexts. The proposal records the experimental tasks feature of the `2025-11-25` specification.